Kenji is building a desktop Model Context Protocol (MCP) client that can store credentials securely. He wants users to stay connected across days, but the Authorization Server never sends anything beyond a short-lived access token, and his client metadata says nothing about renewal.

SEP-2207, an MCP proposal created on 2026-02-04, addresses this. An MCP client that intends to use refresh tokens and is capable of storing them securely SHOULD include `refresh_token` in its `grant_types` client metadata. That entry advertises to the Authorization Server that the client supports refresh tokens. Kenji's client meets both conditions, so he adds the value to `grant_types`. He MUST NOT treat this as a guarantee, since the server keeps discretion under its policies. The proposal is Final and kept as a historical record; the current MCP specification is authoritative.